**Migration note: moving an expense lookup tool to programmatic tool calling**

An application on the Claude API checks whether 20 employees stayed within budget. It uses traditional tool use, where the model is sampled again for each call, so the job costs 20 separate model round trips and pulls thousands of expense line items into the context. A workload with this many calls is the case for programmatic tool calling: Claude writes one script that invokes the tool inside a code execution container, which removes the per-call sampling and lowers latency.

*What changes in the request.* The `tools` array needs two edits. First, add the code execution tool, at version `code_execution_20260120` or later:

```json
{"type": "code_execution_20260120", "name": "code_execution"}
```

Second, add this field to the definition of the existing lookup tool, next to its `name`, `description` and `input_schema`:

```json
"allowed_callers": ["code_execution_20260120"]
```

The `allowed_callers` field is what makes the tool callable from within code execution.

*What stays in the application.* Keep the handler that performs the lookup. The container pauses whenever the script calls the tool, the API sends back a `tool_use` block, and the script resumes after the application provides the result.

*What to expect afterward.* A single script runs all 20 lookups, filters the rows, and returns only the employees who exceeded their limits. The material that Claude has to reason over shrinks from hundreds of kilobytes to a few lines.